A trivia app's first prototype ran as an agent on Claude Managed Agents, and its session usage showed the long house-style instructions being reused. The developer then rebuilt the question writer on the Messages API, and the reuse vanished.

That reuse is prompt caching, which lets the API resume from a prompt prefix it has already processed, and the two products switch it on differently. Managed Agents, where caching is in beta, keeps it always on. The Messages API caches only when the request opts in with `cache_control`, set at the top level or on individual content blocks. In the Python SDK, the top-level form looks like this:

```python
client = anthropic.Anthropic()

response = client.messages.create(
    model="claude-opus-5-6",
    max_tokens=1024,
    cache_control={"type": "ephemeral"},
    system=house_style,
    messages=[{"role": "user", "content": "Write five questions about rivers."}],
)
print(response.usage.model_dump_json())
```

Here `house_style` holds the instruction text.